What should a Claude-based company assistant do when it is unsure? A role prompt can answer that outright: ask for clarification before proceeding. The same prompt can require the assistant to always reference the company's standards or industry best practices, and can forbid it from ever disclosing confidential company information. Those three statements, written for a company called AcmeTechCo, make up the rules for interaction in the AcmeBot role prompting example, where they appear as a bulleted list after the end user's query.